Six hundred credits separate two ways of producing the same 60-word ad on Seedance 2.0: 1800 credits when three segments are each rounded to 15s, and 1200 credits when they are timed tightly at 14s, 8s and 8s. The segments hold 28, 16 and 16 words. There are three of them because the 32 words left after the first segment would take 16s, more than one clip allows. This calculation is the worked example in the QuickDesign skill's reference file `script-and-duration.md`.